**Repairing the installed-plugins list after a hand edit**

Mei, a data analyst, edited a file under `~/.claude` by hand and left a stray comma. Now Claude Code won't switch her over to her employer's add-on catalog, and it reports `The list of installed plugins (installed_plugins.json) could not be read`.

That catalog is a marketplace declared in managed settings, and Claude Code has to read the list before it replaces her own marketplace with it. Her first step is in the shell:

```shell
claude plugin list
```

If the output reports a record that this version of Claude Code can't read, she follows the fix for that message. Otherwise she makes `~/.claude/plugins/installed_plugins.json` readable again, for example by fixing its JSON or restoring it from her own backup. After either fix, she starts a new interactive session so Claude Code can replace the marketplace.